**`voice:pushToTalk` in Claude Code**

`voice:pushToTalk` is the Claude Code keybinding action for dictating a prompt by voice. It is available in the `Chat` context, the main chat input area, when voice dictation is enabled. Its default key is Space. Whether you hold the key or tap it depends on the `/voice` mode. To use another key, map it to `voice:pushToTalk` in a `Chat` block of `~/.claude/keybindings.json`.